Pricing for Claude Fable 5.2 (`claude-fable-5-2`) and Claude Mythos 5.2 (`claude-mythos-5-2`) was identical at launch on November 9, 2026: $8 USD per MTok (million tokens) of input and $40 USD per MTok of output. Anthropic built both for demanding reasoning and long-horizon agentic work. Access was not the same, however. Only organizations verified through Anthropic's verification programs, such as the Cyber Verification Program, could use Claude Mythos 5.2.